**What a successful user profile lookup contains**

A 200 response for a Claude API user profile, as the reference example shows it, includes the identifying values `id`, `name` and `type`, and the two timestamps `created_at` and `updated_at`. Alongside them sit `access_type`, `enforcement_status` and `enforcement_actions`, plus four objects: `external_user_details`, `metadata`, `policy_attestations` and `programs`. This JSON is the `BetaUserProfile` object returned by the beta Get User Profile endpoint, `GET /v1/user_profiles/{user_profile_id}`.